**Why a key reaches some workspaces and not others**

Picture a service account that belongs to two workspaces, with API use allowed in both, while a third workspace doesn't list it as a member. A single key for that account can work in the first two and on admin endpoints, but the third falls outside its reach. That is how a service account key or personal key behaves when scoped to the organization. The alternative, offered since these key types were introduced in the Claude Console on August 27, 2026, is scoping the key to one workspace.